A junior compliance analyst finds a flagged item that, on a closer read, covers a situation her employer is not in. She assumes every flagged item has to be fixed, and she worries that leaving it looks like negligence.

The gap-surfacer skill in the regulatory-legal plugin of Anthropic's claude-for-legal repository takes a different view. It says that sometimes the answer is "we're not going to fix this," and that this is a valid decision, but one that should be documented. The documented form is called risk-accepting the gap, and the skill gives a template rationale:

```
Rationale: "Requirement applies only to [condition we don't meet]. Revisit if [trigger]."
```

The template has two parts. The first states why the requirement doesn't apply, by naming a condition that the company doesn't meet. The second names a trigger for revisiting the decision. The entry also needs an "Accepted by" name of someone with authority.